A lawyer at a hospital supply buyer spends her days on contracts drafted by vendors. She worried that a review tool might push for terms that favor the seller, when her company is the one buying.

Early in setup, the Commercial Counsel plugin in Anthropic's claude-for-legal repository asks which kind of playbook, meaning the team's set of contract positions, to build. A sales-side playbook fits a team that sells its product or service, acts as the vendor and usually works on its own paper. A purchasing-side playbook fits a team that buys from vendors, acts as the customer and usually works on the vendor's paper. A team can also choose both.

The question comes up front because the answer flips nearly every playbook position, including liability caps, indemnity direction, termination rights and IP ownership. She would choose purchasing-side when running `/commercial-legal:cold-start-interview`.